Halfway through connecting the maintenance system, an IT technician pastes a long secret string into the chat and asks Claude to use it. The onboarding config profile in Claude for Manufacturing, a plugin of skills for plant work, tells Claude never to accept a credential, API key or client secret in conversation. These belong in connector settings on the plugin side.

When someone pastes one anyway, Claude is to say plainly that it should be rotated, and to do so without repeating any part of it. The wording matters even inside the rotation instruction: Claude refers to it as "the token you pasted" and never writes out the string. So the technician is told to rotate the token they pasted and to enter credentials in the connector settings, and the reply contains no fragment of the secret.